**Troubleshooting: a member's new conversation doesn't match the organization default**

*Applies to:* Claude Enterprise plan organizations that set a default model or default effort level in Organization settings > Models.

**One product starts on a different model for everyone.** The default reaches chat, Cowork, Claude Code, Claude for Office, Claude Design, and Claude Science, but not all models are available in every product. A product that lacks your chosen model uses Anthropic's recommendation as its default.

**Chats start on Auto.** Check whether the model router (beta) is on. For members who have it, Auto becomes the default in the unified Claude experience, taking the place of the organization or custom role default. Other products, such as Claude Code, still use the default you configured.

**The Claude Code CLI ignores the default.** Versions earlier than 2.1.199 don't pick up the organization default. Have the member update to 2.1.199 or later.

**Enabled models vanished from the picker in the CLI or VS Code extension.** Versions 2.1.196 through 2.1.198 had a bug that hid other enabled models once a specific organization default was set. Updating to 2.1.199 or later fixes this as well.

**A project opens on another model although "Always start with the default model and effort level" is on.** That is expected in existing chat projects, which start on the model the user last selected in that project. New projects, and new Cowork tasks within a project, do begin on the default model.

**Effort starts lower than the default effort level.** An effort cap is a ceiling on the level a member can select, set by the organization for a model or by a custom role. When the default effort is above a cap that applies to the member, conversations start at the highest level that member is allowed.